# Choosing byte caps for tool blocks in remote transcripts

Tool calls and results can be large, so the Compliance API's remote session messages endpoint (Claude Enterprise only) limits how much of each it returns. `tool_use_input_max_bytes` governs `tool_use` inputs and `tool_result_max_bytes` governs `tool_result` blocks. Each defaults to 10,000 bytes.

**You only need to see the start of each block.** Keep the defaults. Anything cut off is marked `"truncated": true`.

**You parse tool inputs as JSON.** A truncated `tool_use` input is not valid JSON. Either skip truncated blocks or raise `tool_use_input_max_bytes` and fetch again.

**You search connector text.** In some organizations, Claude can route connector text through a file instead of writing it in the conversation. The `tool_result` then normally ends with additional `text` entries that contain it, so a search has to cover inputs and results alike. Each entry stops at 10,000 bytes unless you pass `tool_result_max_bytes=-1`. Local session transcripts have no such entries.

**You want the most the server will give.** Pass `-1`, which selects the server maximum of about 1 MiB for each string:

```bash
curl --fail-with-body -sS -G \
  "https://api.anthropic.com/v1/compliance/apps/sessions/remote/cse_01WpQrStUvXyZaBcDeFgHjK6/messages" \
  -H "x-api-key: $ANTHROPIC_COMPLIANCE_ACCESS_KEY" \
  -H "anthropic-version: 2026-10-21" \
  --data-urlencode "tool_use_input_max_bytes=-1" \
  --data-urlencode "tool_result_max_bytes=-1"
```

**You hoped `0` meant no limit.** It returns 400 Bad Request.

**You are fetching chat messages instead.** There the entries are measured in characters: the default is 10,000 characters, and the parameter is `tool_result_max_chars`.